**How does Anthropic's brand skill set colors under the hood? Which library?**

The library is python-pptx. According to its technical details, the `brand-guidelines` skill in Anthropic's article "How to create Skills" (November 19, 2025) uses RGB color values for precise brand matching and applies them through python-pptx's `RGBColor` class. The skill says this maintains color fidelity across different systems. For text, it describes "Smart color selection based on background", so the color is chosen according to what the text sits on. The skill also preserves text hierarchy and formatting while it applies Anthropic's styling.